**Q: My manager doesn't want us forwarding shaky answers. I told him the customer-research skill is supposed to admit it when an answer came only from the web. Was I overselling it?**

You described it accurately. When connected sources are insufficient, the customer-research skill in Anthropic's customer-support plugin tells Claude to be transparent about limitations, and it gives two example statements. For a web-only result: "This answer is based on web research only — please verify against your internal documentation before sharing with the customer." For an answer that lacks internal confirmation: "I found a possible answer but couldn't confirm it from an authoritative internal source." In the web-only case, checking internal documentation comes before anything goes to the customer.